Policies that vary by kind of agent, and that can grow, be promoted or shrink while staying under a signed ceiling, go beyond the single `policy.yaml` of the NVIDIA OpenShell demo in anthropics/claude-quickstarts. The repository includes a policy hook that works this way for Claude Managed Agents sandboxes, leaving each change to be decided by the `openshell-prover` policy checker. From the demo's directory, `managed-agents/self-hosted-sandboxes/openshell`, that hook is found at `../openshell-policy/`.